**Handling a count or defense with no ready element list**

Some causes of action and defenses come up without a prepared list of elements. In that case the elements are mapped from whatever pattern instruction, statute or Restatement controls. A list that is likely to recur across matters gets saved as a template with a citation, and variation among jurisdictions is flagged along with one representative alternative formulation. This three-step procedure is how the claim-chart skill's non-exhaustive element template library grows in Anthropic's claude-for-legal repository.